Once real users are in a minimum viable product, operational work expands fast: contact lists need upkeep, outreach sequences need running, feedback sessions need scheduling, bug reports need triage and iteration cycles need tracking. Anthropic's Founder's Playbook assigns this important but tedious load to Claude Cowork, working through the MCP integrations already used in the Idea stage. When Cowork produces its weekly synthesis of incoming feedback, founders should read it themselves before asking Claude to look for anything significant they missed.